# How to upload a new organization Plugin with cURL

The Create Plugin endpoint of Anthropic's Plugins API, `POST /v1/organizations/plugins`, creates an organization-owned Plugin and its first version from uploaded files. Only Claude Enterprise organizations can use it. Claude Platform (Claude Console) organizations and organizations with HIPAA readiness enabled cannot.

**1. Use the right key.** The call needs an Admin API key that has the `write:plugins` scope.

**2. Send the multipart request.** Name every file part `files[]`, because a part named plain `files` is not read. The files must include the manifest, `.claude-plugin/plugin.json`, and a single `.zip` or `.plugin` archive can carry them all.

```bash
curl https://api.anthropic.com/v1/organizations/plugins \
    -H 'Content-Type: multipart/form-data' \
    -H 'anthropic-version: 2026-10-21' \
    -H "Authorization: Bearer $ANTHROPIC_API_KEY" \
    -F 'files[]=@/path/to/file'
```

The header `anthropic-beta: ce-plugins-2026-09-01` is accepted but optional. Without it, `anthropic-version` must be sent, as it is above.

**3. Check the result.** Success is HTTP 200, and the body is the Plugin object. In a sample response the identifiers can be told apart by their prefixes: `id` starts with `plugin_`, `marketplace_id` starts with `marketplace_`, and both `latest_version_id` and `served_version_id` start with `pluginver_`.

**4. Look at the served version's contents.** A sample `components` entry carries `description`, `name` and `type`, such as a component of type `"skill"` named `"review-pr"`. A sample `content_scan` carries `assessment` (`"warn"`), `reason` (`"credential_exposure"`) and `status` (`"completed"`). A sample `created_by` is a `user_actor` with an `email_address` and a `user_id`. Each of these three fields can also be `null`.

**5. Read failures in the right place.** The endpoint's own error codes appear at `error.details.error_code` in the response body. The Claude API's general HTTP errors can be returned as well.